Before moving a newsletter-writing tool to a new cloud account, a developer runs one experiment on Claude Opus 5.5: change an old message, replay the chat with its earlier reasoning, and see what happens. The request succeeds, and she notes that edits are tolerated.

The experiment shows less than that. Preserved thinking's prefix check compares a replayed `thinking` block with the conversation before it, and `prefix_mismatch_behavior` controls the response to a mismatch. Her request left the field unset. Except on Claude Opus 5.6, Claude Sonnet 5.6, Claude Fable 5.2, Claude Mythos 5.2 and Claude Mythos 5.1, such a request might or might not get the 400. One result promises nothing about later requests, including those moved to a new organization or cloud account.

She should stop the edits or set the field explicitly. On Bedrock and Vertex, accounts and projects first using Claude on or after August 31, 2026 get the 400.